`type: "memory_store"` marks one of three kinds of resource in Claude Managed Agents (beta), alongside files and GitHub repositories. All three are attached to a session as resources. What sets the memory store apart is its purpose: it provides memory that persists across sessions. A session accepts no more than 8 of them.